# Reading prompt cache activity in the Claude API `usage` object

Prompt caching on the Claude API stores the prefix of a prompt up to a breakpoint, a position marked with `cache_control`, so that later requests beginning with the same bytes can reuse it. The response's `usage` object shows how the prompt was split between cached and uncached processing.

| Field | What it counts | Price |
|---|---|---|
| `cache_creation_input_tokens` | Tokens this request wrote to the cache | About 1.25× (the write premium) |
| `cache_read_input_tokens` | Tokens this request was served from the cache | Discounted, at a rate that differs by model |
| `input_tokens` | Tokens that were not cached | Full price |

The name `input_tokens` suggests the size of the whole prompt, but the field holds only the uncached remainder. The real size is a sum:

```
total prompt = input_tokens + cache_creation_input_tokens + cache_read_input_tokens
```

An agent that has been working for hours may report just 4K `input_tokens`. Its prompt has not shrunk: everything else came from the cache and is counted in a different field.

The three fields move in a predictable way during a multi-turn conversation, because a write is billed only for the part of the prompt beyond the highest cache hit. A request in a steady loop should therefore read all that has accumulated and write only the latest turn's additions. When caching is healthy, `cache_read_input_tokens` spans the entire earlier prefix and rises with every turn. `cache_creation_input_tokens` stays small next to the conversation, approximately the last assistant output plus the new input. `input_tokens` covers only whatever follows the final breakpoint.